The app window engine and the sandbox launcher are components that the closed Claude Science desktop app unpacks and runs on Windows, and they land under the data folder instead of beside the installed program. For that reason, an endpoint team that allow-lists by path must include the data folder as well as `%LOCALAPPDATA%\Programs\ClaudeScience`, the per-user program folder.